A horoscope-and-journaling app shows users only Claude's final words, and the reasoning text in each stored response is blank. The developer figures that blank text weighs nothing and leaves it out of her forecast for the next request's size. The forecast keeps coming in low.

On the Claude API, a thinking block that the model keeps in context counts at the length of the full thinking, even when its `thinking` text is empty. An example on Claude Opus 5.5 shows the effect. A first request had 64 input tokens and 505 output tokens, and 163 of those output tokens were hidden thinking. The follow-up request had 583 input tokens.

Measuring visible strings undercounts for that reason. Token counting measures a conversation before it is sent and can replace the home-made forecast.